An engineer at a consulting firm built an internal search assistant that finds passages related to a question. It worked on a small archive, but consultants now complain that its answers miss context as the archive grows. Anthropic's case study on Hebbia, an AI platform for knowledge work that runs on Claude, makes an argument about this situation. It says that as the volume of data grows exponentially, traditional retrieval methods such as RAG fall short for knowledge work. The reason it gives is that these methods cannot handle the nuance, context and scale required for meaningful insights. Hebbia Product Manager Divya Mehta makes a related point there, saying that simple retrieval of relevant text wasn't enough and that users needed comprehensive analysis. Hebbia's Matrix lets users analyze hundreds of documents simultaneously.